**Surely the newer web fetch version inherits ZDR eligibility from the old one?** I assumed moving from `web_fetch_20250910` to a `_20260209` version changes nothing there.

It does change. In the Claude API, the `_20260209` and later versions of web search and web fetch are not eligible for Zero Data Retention (ZDR) by default. Their dynamic filtering feature relies on code execution internally, and that dependency is the reason.

To use one of these versions with ZDR, turn dynamic filtering off by limiting the tool to direct calls. For web search, that looks like this:

```json
{
  "type": "web_search_20260209",
  "name": "web_search",
  "allowed_callers": ["direct"]
}
```

The same field applies to web fetch. It bypasses the internal code execution step. Even then, publishers of fetched sites might retain parameters passed to the URL.